**The file is edited, but the page still loads**

Olu looks after the backend of a brewery's fermentation-tracking app, which runs on a self-hosted Claude Managed Agents server. He changed the settings file to hide the server's web interface, refreshed his browser, and saw the same sign-in screen as before.

That interface is the server's console, which is served by default. Disabling it takes two actions, and Olu has done only the first. The settings file needs this:

```yaml
console:
  serve: false
```

Where the file already contains a `console` section, `serve: false` belongs inside it. A file without one gets the whole section added. The second action is restarting the servers. After Olu restarts them, the server stops serving the console, while the app's agents and sessions keep working through the API.